**Too late to cap spending once the session exists**

A developer enables async tools on a Claude Managed Agents (beta) session, notices that runtime and token costs can rise with this setting, and looks for a way to limit that session's spending. If the creation request had no limit, none can be attached now. The limit is called a session budget, and it must travel in the very request that creates the session with `async_tools` set to `{"type": "enabled"}`.